**Does a Claude retirement hit every platform at once?**

*We call Claude Sonnet 4.5 through a partner's platform, not Anthropic's. My manager heard it was retired and assumes our access ended the same day. Is that how it works?*

Not necessarily. The retirement of Claude Sonnet 4.5 applies to Anthropic-operated platforms, where the model is no longer offered. Partner-operated platforms choose their own retirement schedules, so Anthropic's date doesn't tell you when your partner will withdraw the model. Check with the partner for that. Anthropic's model deprecation listing gives its own retirement date and the recommended replacement. If you depend on context awareness, the ability to track how much of the context window is left, Claude Haiku 4.5 is the only other model that has it.